Streaming code can go wrong in two opposite ways: by expecting every block to be built from deltas, or by expecting every field to be on the start block. A thinking `signature` shows the second error, as it arrives only as a delta. Server-tool results, MCP tool results and `redacted_thinking` show the first, as they are delivered whole in `content_block_start`. Because new block types keep appearing, passing whole blocks through is the default. Both warnings come from the list of streaming assumptions in CLAUDE.md, the contributor guide of anthropics/anthropic-sdk-csharp.